Nadia just shipped an agent for her event-planning company. The closing summary was cheerful and short, but it never said what the agent costs to run, and she wonders whether something was dropped.

Nothing was. The `wrap-up` skill in the GitHub repository anthropics/launch-your-agent tells Claude not to volunteer per-run or per-month spend figures and to answer cost questions only if the founder asks. Nadia simply has to ask.

The rule sits among the skill's voice rules for closing a Claude Managed Agent build. The tone is celebratory, warm and compact, since the founder has shipped an agent that runs without them. Anything enumerable goes in tables. Primitives, the agent's building blocks, are called by their real names (Outcome, Session, Deployment, Vault, Memory store) with a plain gloss on first use. Unverified timings are not allowed.